**Worked example: an internal issue tracker on a Kubernetes install**

A team runs self-hosted Claude Managed Agents on Kubernetes and wants agents to read and update tickets in an internal issue tracker. The tracker exposes its tools through a Model Context Protocol (MCP) server that is reachable only from the team's network, a case that MCP servers are meant for. Three details shape the setup: the MCP server's address is in `192.168.0.0/16`, another group manages its DNS records, and the company's own certificate authority (CA) signed its certificate.

**Step 1: trust the CA.** This comes before allowing the host. The team saves the authority's certificate as `ca.pem` and checks the server values file for `server.trustedCA.configMapName`. It is unset, so they set it to `cma-trusted-ca` and create the ConfigMap:

```bash
kubectl -n cma-server create configmap cma-trusted-ca --from-file=ca.pem
```

Had the value been set already, they would have added the certificate to the `ca.pem` of the ConfigMap it names.

**Step 2: pick the IP address route.** The range would qualify for a private hostname, but the team doesn't control DNS, so they use the address. They verify that the MCP server's certificate includes the address. They also review their other allowed MCP servers, because any of those can redirect requests to a listed address, and they proceed only after deciding that they trust them.

**Step 3: allow and connect.** The address goes into `mcp.allowed_hostnames` in the settings file, and the team applies the change. The agent's MCP server URL then uses the address.